*My manager believes the pricier Claude models cost more because they take longer inputs and write longer answers. True?*

No. Claude Haiku 5.5, Claude Sonnet 5.6, Claude Opus 5.6, and Claude Fable 5.2 all have a 1M token context window and a 128K token max output. Their base prices per million tokens are what differ:

| Model | Input | Output |
| :--- | :--- | :--- |
| Claude Haiku 5.5 | From $0.10 | From $0.50 |
| Claude Sonnet 5.6 | $2 | $10 |
| Claude Opus 5.6 | $4 | $20 |
| Claude Fable 5.2 | $8 | $40 |

The Claude Haiku 5.5 figures are starting prices that apply to prompts up to 100,000 tokens; longer prompts cost $0.50 for input and $2.50 for output.